**Resume imported session? and Continue this conversation?**

**Resume imported session?** and **Continue this conversation?** are prompts that Claude Desktop on third-party (3P) can show the first time a message is sent in an imported session. A session started under the app's earlier third-party configuration on the same computer continues with no prompt, or shows **Continue this conversation?**, where the user clicks **Continue**. Any other imported conversation or session shows **Resume imported session?**, and **Trust and resume** continues it.